**Decision Guide: Will This Edit Update or Replace My External Storage?**

The `anthropic_beta_external_storage` resource of the Anthropic Terraform provider manages a bucket in your cloud account to which Anthropic writes inference data. An edit to its configuration leads either to an update in place or to a replacement, in which Terraform destroys the resource and re-creates it.

**Are you changing `provider_config`?** Expect a replacement. This is the resource's only required argument, it holds the optional nested attributes `aws` and `gcp`, and it cannot be updated in place.

**Are you changing `user_profile_id`?** This also replaces the resource, because the user profile binding can't be changed later. The argument is optional. Once it is set, only Workspaces with that profile can have the storage attached, and the same ID must appear in the bucket's setup.

**Are you changing only `betas`?** The resource is updated in place. The optional list supplies values for the `anthropic-beta` header in addition to `efs-2026-10-01`, which is always sent, and the provider's own `betas`. Should the API stop accepting one of the values, correct the list and run:

```shell
terraform apply -refresh=false
```

**Is the storage in use?** Check this before any edit that causes a replacement. The Anthropic API refuses to delete storage that is in use, so the replacing change fails with the API's message, just as a destroy would. In both cases Terraform keeps the storage in its state.